Tools, as a field of the agent definition shown in the Claude Console agent builder, draws on two sources: a pre-built agent toolset and MCP tools. Using them extends the capabilities of a Claude Managed Agents agent. The builder is in beta on every model. It keeps Tools separate from the MCP servers field, where remote servers are added by URL, and from the Skills field, where Anthropic or custom skills are attached.